**Where to see Claude Code's plugin extension options together**

A developer who wants skills, legacy slash commands and Model Context Protocol (MCP) server configuration shown side by side in one Claude Code plugin can find all three in a single folder. Anthropic's GitHub repository claude-plugins-official contains it at `plugins/example-plugin`. Its README describes it as "A comprehensive example plugin demonstrating Claude Code extension options," and the plugin is named example-plugin.